To watch one of Claude Code's own mods running from source, point Claude Code at its folder in the anthropics/claude-code repository:

```
claude --plugin-dir mods/diff
```

The folder being loaded is a whole plugin. TypeScript lives under `hooks/`, a `hooks/hooks.json` file names the module, and `.claude-plugin/plugin.json` is present. Types for that code come from the plugin API's declarations, kept in `mods/types/` and brought in with `import type … from 'claude-code'`. Every mod folder under `mods/` has this layout.